**Why won't `inspection-to-capa` just tell me the root cause?**

The skill, part of the Claude for Manufacturing plugin, rules out a single confident verdict because a confident wrong root cause closes the investigation and the fix then fails. In step 5 it tells Claude to propose ranked candidate causal chains instead. Each link in a chain has supporting and contradicting evidence attached, and each candidate comes with the cheapest test that would confirm or kill it. If two candidates are supported equally, Claude is to present both. The skill counts a stated tie as a real finding, and the tie names the test that would settle it.